`client.beta().deployments().run(DeploymentRunParams)` runs a Managed Agents deployment through the Anthropic Rust SDK's beta API. The method sends `POST /v1/deployments/{deployment_id}/run`. Its awaited type is `BetaManagedAgentsDeploymentRun`, which sets it apart from neighboring methods such as `pause`, `unpause` and `archive`, since those return the `BetaManagedAgentsDeployment` itself rather than a run.

```rust
// params: DeploymentRunParams
client.beta().deployments().run(params).await
// POST /v1/deployments/{deployment_id}/run
// awaited type: BetaManagedAgentsDeploymentRun
```